**Exactly three, marked wrong**

A case in a Claude eval asks for "at least three examples". An output gives three and fails, because the grader, the function that turns output into a score, demands more than three. In another case the prompt wants reasoning explained, yet the grader compares the final number and ignores the rest. Good instruction-following is punished both times, whether the scoring is an exact match, a unit test, an end-state check or an LLM judge. The property these graders lack is prompt-grader agreement.